**A thread touched seconds ago can still reject an async outcome**

Developers may assume that a conversation active well inside the 5-minute expiry window is safe to continue. For Claude Messages API message threads (beta header `message-threads-2026-08-12`) combined with async tools, that assumption fails. Any continue request that delivers a late result, meaning the outcome of an async call sent after the fact, may come back as a 404 however fresh the thread is. Give each of those requests a recovery path that resends the whole conversation. The case to catch has `error.details.error_code` equal to `thread_not_found`.